**Q: I'm going through old projects and matching models to library versions. When did the Anthropic Python SDK pick up Opus 4.1, Sonnet 4.5 and Opus 4.5?**

All three were added to the Anthropic Python SDK in the second half of 2025:

- **`claude-opus-4-1-20250805`** (Claude Opus 4.1) was added in version 0.61.0 on 2025-08-05.
- **Claude Sonnet 4.5** support came in version 0.69.0 on 2025-09-29.
- **Claude Opus 4.5** support came in version 0.75.0 on 2025-11-24.

Sonnet 4.5 and Opus 4.5 share a version number but reached the SDK in different releases, about eight weeks apart. For projects that still use Opus 4.1, note that version 0.106.0 (2026-06-05) later marked Claude Opus 4.1 as deprecated.